**Q: Once the first segment of my QuickDesign UGC video finishes, what will Claude show me and what choices do I get?**

In a multi-segment plan, the QuickDesign plugin's UGC video pipeline tells Claude to surface Segment 1's video URL in the chat. The `--wait -o <seg1.mp4>` step of the generate command prints that public URL. Claude then calls the `AskUserQuestion` tool with three options:

- **Looks right — render Segs 2..N**, which is recommended if Segment 1 is clean
- **Re-render Seg 1**, to tweak the prompt, reference, duration or quoted speech
- **Cancel the multi-segment plan**

Only the "Looks right" answer lets Claude continue to extracting Segment 1's audio and to the parallel fan-out that generates the remaining segments.